Automatic ticket pulling by the launch-watcher agent is what a user of Anthropic's product-legal plugin gains by connecting Jira; without the connection, PRDs and review docs are pasted in by hand and the plugin still works. Claude Code users connect by adding the Jira MCP to their config or through `/mcp`, and Claude Cowork users follow Settings → Connectors → Add → Jira → sign in. These steps are the example phrasing in the `cold-start-interview` skill of the anthropics/claude-for-legal repository.